A help desk lead at a university runs a trial on one laptop before rolling Claude Desktop out through the school's LLM gateway. He asks Claude to create a file outside the project folder, and the whole turn fails with an error.

The Claude Desktop diagnostic report shows where the failure sits. He goes to **Help > Troubleshooting > Generate Diagnostic Report**, selects **Export to file**, and opens `cli-diagnostics-log.txt` in the saved `.zip`. For the `cli_api_auto_mode_server_check` event he finds only a `requested` line, which means that the Auto mode session asked the model provider to review Claude's actions.

When that lone line accompanies a failed turn, the request that asked for the review got an error. A session writes each kind of line only once, so any retest needs a new session. If troubleshooting doesn't help, he can share the report with his Anthropic representative.